"Could we switch it on for one team, try it, and switch it off if something breaks?" asks a developer at a pharmacy refill service. Her company already has the healthcare configuration on its older Anthropic organization and is now moving patient messaging to Google Cloud.

The configuration is HIPAA readiness, and on Claude Models on Google Cloud (Anthropic managed), the Claude API that Anthropic runs for a Google Cloud project, a trial like that isn't possible. HIPAA readiness covers the whole organization. After it is enabled, it is permanent, and an administrator can't disable it. It also doesn't carry over from another Anthropic organization, so the older one's status doesn't apply.

Before enabling, she should compare the features her service uses with the feature eligibility table and review what HIPAA readiness does not cover. The HIPAA Implementation Guide at `https://trust.anthropic.com/resources` describes requirements and covered features.